**Getting Claude Code's system prompt back in TypeScript**

TypeScript projects that relied on Claude Code's system prompt under the Claude Code SDK (v0.0.x) lose it on migration, since Claude Agent SDK v0.1.0 made a minimal prompt the default. To bring it back, add an `options` object to the `query` call and set `systemPrompt` to a preset object instead of leaving it out. The preset to name is `claude_code`.

```typescript
import { query } from "@anthropic-ai/claude-agent-sdk";

query({ prompt: "Hello", options: { systemPrompt: { type: "preset", preset: "claude_code" } } });
```